**Attaching a prompt or a command to a Claude Code event**

To attach either a prompt or a shell command to an event, a Claude Code hook configuration nests three levels: the event name as a JSON key (Stop, SessionStart, Notification, PreToolUse or PostToolUse, for example), an array of entries that each carry a "matcher", and inside each entry a "hooks" array. A prompt hook supplies a "prompt" string, while a command hook supplies a "command" string.

```json
{
  "SessionStart": [
    {
      "matcher": "*",
      "hooks": [
        {
          "type": "command",
          "command": "bash ${CLAUDE_PLUGIN_ROOT}/scripts/load-context.sh"
        }
      ]
    }
  ]
}
```

This layout appears in the hook patterns reference (references/patterns.md) of Anthropic's plugin-dev plugin.